**Q: I've written my docker-compose.yaml for MCP Tunnels. Do I have to make the certificates by hand now?**

No. In the Docker Compose deployment of MCP Tunnels (private beta), the one-time `setup` service handles that. Paste your API token at the hidden prompt, then run it:

```shell
read -rs API_TOKEN && export API_TOKEN
docker compose run --rm setup
```

That command creates a tunnel through the Tunnels API, generates a certificate authority (CA) and a server certificate, registers the CA with Anthropic, and writes everything to `./tunnel-data/`. You need the tunnel domain for the gateway configuration, so read it next:

```shell
sudo cat tunnel-data/tunnel-domain
```

Revoke the API token before you go any further.